Rewriting instructions is a natural response when a Claude app fails eval cases after moving to a newer model, but the prompt does not reach every problem. Cost-reduction measurements include one newer model whose way of failing lay wholly outside what prompt edits could repair. The same measurements found prompt gains on two other counts, +30 and +15 points on two model families, to be model-specific. A failure that lies beyond the prompt's reach in this way is called not prompt-addressable.